**Acceptance tests for the day the Claude Compliance API comes back on**

Run these checks after an organization re-enables the Compliance API following an off period. They confirm that temporarily blocked data is reachable again, and they separate an expected gap from a real fault.

**Credential.** The Activity Feed, which lists organization-wide activity events, accepts any key that has the `read:compliance_activities` scope. Tests 1 to 3 use such a key with this endpoint:

```
GET /v1/compliance/activities
```

**Test 1: Access Transparency events from the off period.** Skip this test unless the organization is enrolled in Access Transparency. *Expected:* the feed returns them. These events kept being recorded while the Compliance API was off, and only reading was blocked.

**Test 2: older activity.** *Expected:* events recorded before the switch-off are present, since turning the Compliance API off doesn't delete them.

**Test 3: other activity from the off period.** *Expected:* nothing. That activity wasn't recorded and can't be recovered. New events appear from the moment the Compliance API was turned back on, so an empty stretch here counts as a pass.

**Test 4: plugins, connectors, and connector requests.** Use a key with `read:compliance_org_data` and read these through the Admin API. *Expected:* the reads work. Keys can't make them while the Compliance API is off, and they can once it is on.

Tests 1 and 4 cover the two kinds of data that an off period makes unreadable for a time without preventing later access. A missing result there needs investigation, whereas the gap in test 3 is permanent.